**Five misconceptions about editing a live Claude API conversation**

These corrections concern Claude models with preserved thinking, where altering `system`, `tools` or earlier messages can invalidate later thinking blocks, fail the prefix check and produce a 400 error.

**"Claude no longer reads a cleared reminder, so I can drop it."** A system message sent with `clear_at: "next_user_message"` (beta header `mid-conversation-system-clear-at-2026-08-21`) stays in `messages` unchanged after the API clears it. Removing or rewording it invalidates the thinking after it. Take one out only when it holds content that must be deleted, such as a secret or personal data.

**"Toggling `defer_loading` is harmless."** That flag keeps a tool out of Claude's context until something refers to it, and turning it on or off counts as changing `tools`. Setting it on every tool is a separate error: with no non-deferred tool, the request can get a 400 error naming `defer_loading`.

**"I can always add a text block beside tool results."** Two cases forbid it. If the turn also called a server tool that has no result yet, or used programmatic tool calling, the user message may contain only `tool_result` blocks. Hold the text for the next user message.

**"One header is enough to attach an MCP server late."** Connecting a server through the MCP connector mid-conversation takes `inline-tools-2026-09-15` together with either `mcp-client-2026-09-15` or `mcp-client-2026-11-21`. The server's `mcp_toolset` is defined in a `tool_addition` block.

**"Every Claude model accepts system messages mid-conversation."** Only certain platforms and models do. On the platforms that support them, every model with preserved thinking is among those that accept them, but a switch to another model calls for checking availability first.